Claude Opus 4.5 was the tipping point for Impel, the automotive AI company, according to its Chief of Staff Benjy Kest, who said it "felt like the first truly agentic model we had used." Impel selected Opus for the multi-step work needed across engineering and product. In Anthropic's case study, Kest said the company could hand off multistep workflows across MCPs (Model Context Protocol connections) and trust Opus 4.5 to carry the work through without hardcoding every step.